The consumption pool on Claude Enterprise is organization-wide. It holds the usage, measured in tokens, that drives the bill alongside headcount, and every group draws on the same pool. One group's heavy month therefore comes out of what everyone shares. Spend caps determine whether a group can actually run the pool down. There are three cap levels, none of them is mandatory, and any level left uncapped is simply unlimited.